The cache diagnostics beta gained API support in the `ant` CLI, Anthropic's command-line tool, with version 1.8.0 on 2026-05-13. The feature was in beta at that release. Version 1.36.0, dated 2026-09-28, later reported cache diagnostics as generally available (GA), with `diagnostics` on `Message` and `MessageCreateParams`.